Whether a Claude Desktop on 3P user must approve certain configuration values depends on where the values come from. An MDM profile, the local configuration file and the Enterprise Admin Console need no approval. A bootstrap server's value waits for the user's approval, unless machine-scoped device management supplied that server's address, and the `trustBootstrapDelivery` key can override this default. Keys that behave this way are labeled "Consent required" and include `inferenceVertexProjectId`, `inferenceAnthropicAwsWorkspaceId`, `inferenceBedrockAwsCliPath`, `inferenceBedrockAwsDir`, `inferenceBedrockProfile` and `inferenceBedrockSsoRoleName`.